**What a label like `my-app-3f` means in Claude Code**

A listing of running Claude Code sessions, for example the output of `claude agents --json`, may show an entry made of a folder name and two extra characters, such as `my-app-3f`. The session can't be resumed by that label. It gives way once the user sets a name or Claude Code generates a title. On versions before v2.1.341, only naming the session or accepting a plan removes it. This label, assigned at start to interactive sessions that have no name, is the default display name.